**Telling users what a slash command expects**

Someone typing a custom Claude Code slash command needs to know which values to supply and in what order. A pull request review command, for instance, might want a PR number, a priority and an assignee. Writing those names into the command file's YAML frontmatter documents them for autocomplete, aids discovery and records the command's interface. According to the plugin-dev plugin's command-development skill, the field for this is `argument-hint`. It takes a string, and nothing is set unless the author writes it:

```yaml
argument-hint: [pr-number] [priority] [assignee]
```